**How Haiku sub-agent results are laid out in a multi-document pipeline**

The Claude Cookbook recipe "Using Haiku as a sub-agent" (published March 13, 2024, written in Python with the `anthropic` library) splits a financial question between two models. Claude Haiku 5.5 acts as a sub-agent, meaning a model that handles one piece of a larger job: it extracts information from Apple's earnings release PDFs for the 2023 financial year. Claude Opus 5.5 then writes the answer and creates a matplotlib graph.

When the recipe displays the extraction results, each Haiku 5.5 output sits inside an XML tag whose attribute names the quarter:

```
<info quarter="Q3"># Apple Inc. Earnings Analysis – Q3 FY2023
...</info>
<info quarter="Q2"># Apple Inc. – Q2 FY2023 Earnings Document Analysis
...</info>
```

The label ties every figure in a block to the quarter it came from.

Inside the tags, the sample extractions are Markdown reports with numbered sections in common:

1. Document Identification
2. Total Net Sales for the Quarter
3. Net Sales by Category
4. Net Sales by Reportable Segment
5. Key Contributors to Changes in Net Sales
6. Supplementary Context

The sales sections hold tables. Haiku 5.5 placed the current quarter beside the same quarter of the prior year and added columns for dollar change and percent change. The Q3 segment table, for example, lists Europe at $20,205 million against $19,287 million, a change of $918 million or 4.8%. Year-to-date figures appear in separate tables, which cover nine months in the Q3 FY2023 report and six months in the Q2 FY2023 report.